**Exposing a tool from a v2 TypeScript MCP server**

Offering a tool from an MCP (Model Context Protocol) server means supplying what it is called, how it is described and what it does. In TypeScript SDK v2 the behavior is an async handler that returns text in this shape:

```typescript
async ({ name }) => ({ content: [{ type: "text", text: `Hello, ${name}!` }] })
```

The descriptive part is a config object holding `title`, `description`, `inputSchema: z.object({...})` (a Zod object schema) and `annotations`, for instance `{ readOnlyHint: true }`. Name first, config second and handler third are passed to `server.registerTool`, as the SDK v2 guide in Anthropic's mcp-builder skill demonstrates.